Live external state is anything outside a Claude app that the feature under evaluation relies on, such as a database, a search index or a customer's private documents. An eval of such a feature is reproducible only with fixtures or a test instance standing in for that state. The dependency should be noted at the very start of eval design, since the existence or absence of fixtures or a test instance shapes everything that is built afterward.